Whenever a form field is blank, the signup code for a language-exchange app fills in "unknown". The developer is about to pass those values along when registering each customer with Anthropic, figuring that he can blank them out later.

He can't. On a Claude Platform user profile, the record for one end customer's API traffic, a value in `external_user_details` can be replaced later but can't be cleared. A placeholder would remain until he had a real value to put over it. An unknown value should be left out of the request.

This Python SDK call omits `country` because the app never collected it:

```python
import anthropic

client = anthropic.Anthropic()

profile = client.user_profiles.create(
    external_user_details={"reference_id": "learner-5530"},
)
```

The response then shows `"country": null` in `external_user_details`.